A recruiter filling three nursing roles juggles applicants at different stages, interviews to book and one offer ready to go out. The hospital group hires through Darwinbox. With the Darwinbox MCP server in Claude, recruiters and HR teams can search candidates, move them through the pipeline, schedule interviews, submit feedback, trigger offers and run onboarding end to end. The recruiter can ask Claude to find a candidate, advance her to the next stage and schedule her interview, and later trigger the offer and carry on into onboarding. Steps that write to Darwinbox go through review first: Claude presents the details and asks for confirmation. Everything runs under the recruiter's own Darwinbox role permissions.